**Keeping a custom `/ship` or `/steward` without renaming**

A custom `/ship` or `/steward` skill or command can keep its name in Claude Code if you turn off the built-in versions that would override it. First, remove any `skillOverrides` entry that turns off your own command. Second, disable the built-in commands in settings: `"ship-local": "off"` under `skillOverrides` for `/ship` alone (v2.1.333 or later), or the `CLAUDE_CODE_DISABLE_SHIP` environment variable for both (v2.1.331 or later). Third, restart Claude Code.